A staff engineer named Hannelore is writing a one-page cheat sheet for new hires and needs to list every workflow they can start by typing a slash. In the engineering plugin from Anthropic's `anthropics/knowledge-work-plugins` repository there are six. Slash commands are explicit workflows: nothing happens until the user invokes one. Her sheet ends up with `/standup` for the daily update, `/review` for code changes, `/debug` for tracking down a fault, `/architecture` for design decisions, `/incident` for outages, and `/deploy-checklist` for the moments before a release. She adds a note that these differ from the plugin's skills, which are domain knowledge Claude uses automatically when relevant, so a new hire types the six commands but does not need to call the skills by hand.